A regional insurance brokerage runs two kinds of AI work. Thousands of times a day, it sorts incoming emails into folders, and a few times a day it asks a model to compare long policy documents. Marco, the operations director, suspects that the simple sorting job is going to a model far more capable than it requires.

Ramp Router, an AI router in the Claude Marketplace, addresses this mismatch with what its listing calls "Route by task." According to the listing, the product sends requests to models that meet the performance each task needs at the right cost. The business has performance requirements for each kind of work, and its requests go to models that satisfy them "without paying for more capability than the work needs." For Marco, the email sorting and the policy comparison need not be served by the same model.